**Q: So we tweaked a Claude setting yesterday, and today the attestation on that Security posture control is gone, weeks ahead of its end date. Bug?**

Probably expected. In claude.ai Security posture, an attestation (a person's recorded statement about a control) ends when the control's current value, `current_value`, changes, if the control is one of two kinds:

- Automatic, where a check compares the current value with the recommended one, such as `sso_enabled`.
- Information-only, which has no recommended value and isn't rated, such as `allowed_invite_domains`.

One more trigger applies to some automatic controls only: an Accepted risk (`accepted_risk`) attestation ends once the control's check passes. Someone clearing or changing the attestation would also end it early.